Risk can be assessed apart from order handling when a separate service, with a data store of its own, reacts to events asynchronously:

```java
@Service
public class RiskService {
  @EventListener
  @Async
  public void handleOrderCreated(OrderCreatedEvent event) {
    // Independent risk calculation with its own data store
    RiskAssessment assessment = performRiskAssessment(event.getOrder());

    if (assessment.isApproved()) {
      publishEvent(new RiskApprovedEvent(event.getOrderId(), assessment));
    } else {
      publishEvent(new RiskRejectedEvent(event.getOrderId(), assessment));
    }
  }
}
```

The incoming `OrderCreatedEvent` originates in a REST controller that uses `@CircuitBreaker`, stores the order as `PENDING_RISK_CHECK` and replies with an accepted response. That controller is `OrderService`, and the pair forms the illustrative microservice example in Anthropic's Code Modernization Playbook.